**Code and file concerns in `content_scan.reason`: four values**

`remote_code_instruction_loader` marks a plugin that tells Claude to download and run, or follow instructions from, outside content that can change after installation. `hidden_code_execution` marks one that runs bundled code while telling Claude not to reveal what it does. `unanalyzable_binary` means a compiled or unreadable program is included, so the scan could not verify its behavior. `destructive_persistence` means the plugin can delete or corrupt the member's files, or install programs that remain after it. The Claude Enterprise Plugins API returns these on `warn` or `fail` scans, hyphenated under the `ce-plugins-2026-09-01` beta.